An unusual value in a dataset can have three causes, and each calls for its own treatment. A mistake, like a negative age or a 1970 timestamp, gets corrected or dropped. A real but extreme observation is retained, and a robust measure such as the median may serve better than the mean. A record from a distinct group, for instance enterprise accounts mixed in with SMB customers, is split off for its own analysis. Sorting outliers this way, with no automatic deletion, is what the statistical-analysis skill of Anthropic's Data Analyst plugin instructs Claude to do.